A description of the desired workflow is what the user supplies, and Claude carries out the remaining steps. Those steps are finding suitable platform actions in the action catalog, resolving each action's ID and parameters, writing YAML with trigger configuration and CEL expressions, validating the file, importing it to the user's CID, and releasing it so that it can execute. This is the usage pattern given in the Claude marketplace listing for the CrowdStrike Falcon Fusion plugin.